Everything compiles, the test inputs are reviewed, and the grader for a coffee roaster's Claude-powered brew-guide assistant was wired up an hour ago. The developer's plan for finding wiring mistakes is to launch the whole paid run and see what looks odd.

The Claude API skill includes an audit checklist for newly built evals, meant to be run before the first paid call. It takes minutes and catches most wiring bugs before they waste a full pass. Its minimum covers must-pass and must-fail control inputs, bad answers fed to any model acting as judge, a deliberately induced API error, and the trial run's noise floor set beside the hoped-for change.

Findings are reported briefly, the most severe first, with an offer to fix. For the roaster, a grader that passes empty output would head the list, above any cosmetic issue.